**`com.anthropic.claudefordesktop` needs its own payload**

`com.anthropic.claudefordesktop` is the macOS preference domain for Claude Desktop. In a profile that you write yourself, give it a payload separate from every other preference domain, Claude Code's included. The reason is that macOS, given one `com.apple.ManagedClient.preferences` payload listing several domains, can apply one of them and drop the others, and it shows no error when that happens.